**Q: We're a small shop with no device management tool. How do I get my working third-party Claude Desktop setup onto a teammate's laptop?**

On your device, open Claude Desktop's in-app configuration window, export **JSON config** from the **Export** menu, and send the file to your teammate. They open the same window on their device (**Help → Troubleshooting → Enable Developer Mode**, then **Developer → Configure Third-Party Inference…**) and follow these steps:

1. Open the configuration picker at the top right.
2. Choose **Import configuration…** and select the file.
3. Click **Apply Changes**.
4. Click **Relaunch now**.

The exported file holds your API key in plain text, so handle it as you handle the key. Don't copy files from the `configLibrary/` directory as a shortcut.